At a media company, the gateway team hides real model names behind house names such as `newsroom-default`. Andre, who manages Claude Desktop there, needs the app to know which Claude model sits behind that name.

Claude Desktop on third-party (3P) handles such routing aliases through `behavesAs`, which requires Claude Desktop 4.29.0 or later. Andre lists each alias in `inferenceModels`, the explicit model list for an LLM gateway, and sets `behavesAs` on the alias's entry to the ID of the Claude model that it routes to, such as `claude-sonnet-5`.

Because `newsroom-default` contains no model version, users who pick it get the **Effort** control of `claude-sonnet-5`, and sessions assume that model's context window. An alias that does contain a model version is a separate case, handled by mapping an unrecognized model ID to a Claude model.